**Telling my Skills apart from Anthropic's**

*How can my code tell whether a Skill is one we wrote or one that Anthropic ships?*

Check `source` on the `BetaSkill` object, the beta Claude API object that describes a Skill and that `POST /v1/skills` returns. It records the Skill's origin and appears as a nested object:

```json
"source": {
  "type": "custom"
}
```

Four values are possible:

- `"custom"` marks a Skill that the platform user authored, and it is private to that user's workspace.
- `"anthropic"` marks one that Anthropic published, which is shared and read-only.
- `"anthropic_example"` marks a sample Skill published by Anthropic.
- `"plugin"` marks a Skill resolved from an installed plugin.

Your own Skills are the `"custom"` ones.